# Five mistaken assumptions about offering ZDR to end customers

Companies that build on Claude and offer zero data retention (ZDR) to their own customers ("end customers") check them against Anthropic's eligibility list. The assumptions below are wrong.

**"The customer is on the list, so ZDR is active."** A match only establishes eligibility. The platform still has to mark the end customer as eligible and separate their traffic. Marking requires the ID of the list version used, so the ID, the date and the result belong in each customer's record. Nothing is required of the end customer.

**"The parent matched, so the subsidiary is covered."** Each legal entity, including a subsidiary or a government agency, gets its own check on its primary domain, with personal email domains like `gmail.com` ignored. A parent's match extends to related entities only with Anthropic's written confirmation.

**"We can forward the CSV to whoever asks."** Every version (one complete CSV file, ID prefixed `elst_`) is confidential under the Agreement with Anthropic. It serves eligibility checks only and stays with the people in the organization who do them.

**"Accepting the terms affects only our ZDR workspace."** With Legacy ZDR, accepting the Platform Zero Data Retention terms in the Verification Portal opens ZDR access to the covered models. That access reaches every workspace lacking 30-day retention in the organization serving end customers, the Default Workspace among them. The workspace for ineligible end customers has to exist before their requests go to these models.

**"On a cloud platform, acceptance is the last step."** The Anthropic account team should be contacted before acceptance, since they might have to set up access. Until they confirm ZDR is on, don't depend on it or move eligible traffic there. Amazon Bedrock might additionally require an opt-in at AWS afterward.